On the order of 1,000 new customers in four to six weeks was the target for a pilot aimed at small businesses buying one product digitally, a group hard to cover with dedicated human attention. The pilot tested the agentic go-to-market capability that Cox Communications was building with Accenture. Eric Pace, Cox's Head of AI, said in Anthropic's June 29, 2026 case study that it was a blueprint to apply everywhere, "ultimately driving toward our goal, which is to make the company 10x what it is."